A freelance illustrator keeps a record of every purchase in a spreadsheet, but she dreads scrolling through hundreds of rows whenever she wonders where her money went last month. She would rather ask the question in plain words and get an answer.

Her spreadsheet is a Tiller spreadsheet, and the Claude marketplace lists a plugin named Tiller for this case. Its description reads "Connect to your transactions in your Tiller spreadsheet". The plugin allows Claude to access those transactions, and that access is what lets a user ask Claude questions about their spending. To set it up, she opens the Tiller listing at https://claude.com/marketplace/plugins/tiller and selects "Add to Claude", a link that opens in a new tab.